If your organization lives in the Claude Console, some administrative calls on Claude Platform are out of reach. You cannot call the groups endpoints, read custom roles, work with Claude Academy enrollments, or use the Plugins API or Spend Limits API. The same restriction covers the beta Claude Code Managed Settings API, the beta project tag endpoints and the beta Claude Tag API. All of them are Enterprise-only, meaning callable by Claude Enterprise (claude.ai) organizations alone.